An agent that runs several tools in sequence can reason in the gaps, thinking after one tool call and before the next. On the Claude API, Claude does this interleaving of thinking between tool calls automatically when the request uses adaptive thinking, the mode in which Claude controls when and how much it thinks. The setting looks like this:

```
thinking: {type: "adaptive"}
```